**Deciding whether a search agent is finished, paused or broken**

After each Messages API call, an agent loop with server-side tools has three choices: return the answer, call again, or fail. The Claude Cookbook's Python agentic search harness also caps one question at 100 turns unless `max_turns` is changed, raising a `RuntimeError` once the cap is used up. The choice comes from `response.stop_reason`. A value of `end_turn` means done, and the text blocks are concatenated into the answer. Both `pause_turn` and `max_tokens` mean another call, while everything else is treated as unexpected:

```python
if response.stop_reason == "end_turn":
    final_text = "".join(
        b.text for b in response.content if getattr(b, "type", "") == "text"
    )
    return {"text": final_text}  # the harness also returns usage and a transcript
if response.stop_reason not in ("pause_turn", "max_tokens"):
    raise RuntimeError(f"unexpected stop_reason={response.stop_reason}")
```